# Code review: a script that removes a workspace member

A teammate submitted this shell command to remove a user from a workspace with the Claude API's Delete Workspace Member endpoint, which is one of the beta organization endpoints:

```bash
curl https://api.anthropic.com/v1/organizations/workspaces/$USER_ID/members/$WORKSPACE_ID \
    -H 'Authorization: Bearer $ANTHROPIC_API_KEY'
```

**Comment 1: the IDs are swapped.** The segment after `workspaces` is the `workspace_id` path parameter, the ID of the Workspace. The segment after `members` is `user_id`, the ID of the User being removed. Both are strings. This draft has them in the opposite positions.

**Comment 2: the method is missing.** Delete Workspace Member is a `DELETE` request, so the command needs `-X DELETE`.

**Comment 3: the key will not expand.** A bearer token in the `Authorization` header matches how Anthropic's example authenticates, but single quotes stop the shell from substituting `$ANTHROPIC_API_KEY`. Use double quotes.

**Comment 4 (non-blocking): there is no version header.** Leaving out `anthropic-version` is allowed, because this endpoint treats that string header as optional. Anthropic's example sends `anthropic-version: 2026-10-21`, and adding that line keeps the script aligned with it.

The revised command:

```bash
curl https://api.anthropic.com/v1/organizations/workspaces/$WORKSPACE_ID/members/$USER_ID \
    -X DELETE \
    -H 'anthropic-version: 2026-10-21' \
    -H "Authorization: Bearer $ANTHROPIC_API_KEY"
```

With the path order, the method and the quoting fixed, the request addresses the membership of the user in `USER_ID` within the workspace in `WORKSPACE_ID`.